**Authenticating and installing before running `mcp-server-typescript`**

Either a one-time login or an API key satisfies the authentication requirement. The login is a single command:

```bash
ant auth login
```

The alternative is a key from platform.claude.com stored as `ANTHROPIC_API_KEY` in the `.env` file. Alongside credentials, the setup calls for Bun, `@anthropic-ai/sdk` ≥ 1.0.0, and the `ant` CLI at 2.0 or later, which `brew install anthropics/tap/ant` provides. These are the prerequisites of the Claude Managed Agents TypeScript MCP server, found at `managed-agents/mcp-server-typescript` in the anthropics/claude-quickstarts repository.